For a hotel group's rate-checking agent, the plan is two browsing setups in each request: a restricted one for competitor sites and a fuller one for the group's own booking pages. The developer intends to list the browsing entry twice and add a small custom launcher tool named `browser`.

Claude's browser use tool rules out both ideas. A Messages API request can contain only one browser toolset entry, and no other entry in `tools` can be named `browser`. The single entry has a `type` and no `name`:

```json
{ "type": "browser_toolset_20260801" }
```

The launcher needs another name, such as `launch_session`. The restriction covers the name `browser` itself; a custom tool may still share a name with one of the toolset's member tools, such as `screenshot`, since `toolset_name` tells the calls apart. To work on several sites under the one entry, Claude has the tab members `new_tab` and `switch_tab`.